**Worked example: triaging a recommendation feature with the privacy-legal plugin**

A lawyer using the privacy-legal plugin from Anthropic's claude-for-legal GitHub repository runs the `use-case-triage` skill with this command:

```
/privacy-legal:use-case-triage "New feature that uses behavioral data to personalize content recommendations"
```

Suppose the product team then offers three reasons to wave the feature through. The skill has an answer for each.

First, the team says the feature only calculates a preference for each person. The skill counts a predicted preference or a behavioral score as an inferred attribute, and it tells Claude to treat that attribute as personal data for triage. "We're just computing a score" is not allowed to obscure what the score represents.

Second, the team calls the launch "just a pilot". Under the skill, a pilot gains no exemption if it touches real user or employee data. It faces the same triggers and receives the same classification, and it should have a PIA (Privacy Impact Assessment) whenever one is required.

Third, the team says that "the vendor handles all the privacy". The skill's reply is that the vendor handles the infrastructure, while the company still determines the purposes as controller. Should personal data flow to that vendor, a DPA (data processing agreement) is required, and triage of the purpose goes ahead.

Claude is then told to finish with the next-steps decision tree from the `## Outputs` section of the plugin's CLAUDE.md. The five default branches are draft the X, escalate, get more facts, watch and wait, and something else. They get tailored to this triage result, and the lawyer chooses among them.